**Adding a per-agent stop icon to a thread list**

*Hi! My dashboard shows one row per thread of a multiagent Claude Managed Agents session, and I'd love a little stop icon on each row. Is it possible to interrupt just that row's thread?*

Yes. Send a `user.interrupt` event and pass the `session_thread_id` of the thread in that row; only that thread is stopped. Make sure the ID is really present when the icon fires. If `session_thread_id` is left out, the same event interrupts every non-archived thread in the session, including the primary, so a missing value turns a single-row stop into a full stop. One limit applies: while the session is paused at its budget, with all threads at the cap, an interrupt is accepted but changes nothing.